`old_str` and `new_str` are the inputs that drive `str_replace`, a command of the `text_editor_code_execution` sub-tool in the Claude API's code execution tool. The command swaps the first for the second in the file at `path`:

```json
{
  "command": "str_replace",
  "path": "config.json",
  "old_str": "\"debug\": true",
  "new_str": "\"debug\": false"
}
```

The result places the edit with `old_start`, `old_lines`, `new_start`, and `new_lines`. Its `lines` field is a diff in which `-` prefixes removed lines and `+` prefixes added ones.